**Q: Ownership and modes for `data/` on an added Docker Compose host? Claude Enterprise MCP tunnel. Putting it in config management.**

All of these belong to user `65532`, with three different modes.

The `data` directory is `0700`, with owner and group `65532`:

```bash
sudo install -d -m 0700 -o 65532 -g 65532 data
```

The TLS files copied from the first host, `data/tls.crt` and `data/tls.key`, get owner `65532` and mode `0600`. Delete any copy you made to transfer them.

The connect token file, `data/connect-token`, is `0400` with owner and group `65532`. From the deployment directory:

```bash
(
  sudo -v && printf 'Connect token: ' && read -rs TOKEN; echo
  [ -n "$TOKEN" ] && printf %s "$TOKEN" |
    sudo install -m 0400 -o 65532 -g 65532 /dev/stdin data/connect-token &&
    sudo ls -l data/connect-token
)
```

The listing should show the current time and a size above zero.